**Q: My pipeline has simple steps and one hard step at the end. Can I make Claude think less on the easy calls?**

The effort parameter on the Claude Platform does this. It controls how much reasoning the model does on a given call, so different steps of one pipeline can use different settings. Anthropic's August 2026 cost guide recommends dialing effort down for routing and extraction and turning it up for the final recommendation. The result, according to Anthropic, is that you pay peak rates only on the calls that need them. The guide says effort controls apply to any of the models it lists: Fable, Opus, Sonnet and Haiku.